**We send screenshots and other images to Claude Opus 4.5 and use the coordinates that come back. What should we look at when upgrading to Claude Opus 5.6?**

Recheck two things: your costs and your coordinates. Both are on the Claude Opus 5.6 migration checklist for Messages API requests that include images, when the starting model is Claude Opus 4.6, Claude Opus 4.5 or Claude Opus 4.1. For your application, that means treating neither the cost figures nor the coordinate handling from Claude Opus 4.5 as settled. Run representative images through `claude-opus-5-6` in a development environment, review what those requests cost, and confirm that the coordinates still work with your code.